A platform engineer named Tomasz copied a working command that pulls Anthropic's messages to his organization. His company, though, uses Claude Platform on AWS, and the command he copied points at `api.anthropic.com`. He needs the address for his own setup.

On Claude Platform on AWS, the beta List Review Notices endpoint, which returns Anthropic's compliance review notices newest first by default, has its own hostname, and the AWS region sits inside it:

```text
https://aws-external-anthropic.$AWS_REGION.api.aws/v1/compliance/review/notices
```

Tomasz sets `AWS_REGION` in his shell, and the value lands between `aws-external-anthropic.` and `.api.aws`. The path `/v1/compliance/review/notices` stays as it was, and the method is still GET. Changing the host is only part of the move, since the AWS request is also signed with `--aws-sigv4 "aws:amz:$AWS_REGION:aws-external-anthropic"`, which reuses the same region variable.